A failed `kubectl -n cma-server port-forward --address 127.0.0.1 svc/cma-server 8400:8400` can mean that some other program occupies port 8400, and that program could read any key sent there. Release the port and repeat the command before going on. Once the forward to your self-hosted Claude Managed Agents server on Kubernetes runs, export these in another terminal:

```bash
export ANTHROPIC_BASE_URL=http://127.0.0.1:8400
export ANTHROPIC_API_KEY=$(kubectl -n cma-server get secret cma-server-keys -o jsonpath='{.data.CMA_SERVER__API_KEY}' | base64 -d)
```

Avoid `localhost` in the URL. These are a new install's names, which differ under `earlierNames: true`. The two variables direct the `ant` CLI to your server.